When one bad part turns up and its cause could have touched an entire production run, every part in that run is treated as suspect until proven otherwise. The single part someone happened to find is rarely the true count of affected parts. This principle governs how quantity is reported in nonconformance reports under the NCR contract, a handoff document in the claude-for-manufacturing plugin of Anthropic's claude-plugins-official repository.